Field technicians use a repair assistant over unreliable connections, so its backend retries often. The developer worries that a retry could introduce the same parts-lookup tool twice in one conversation, and has begun building a table that records which definitions were already sent.

On Claude Platform's Messages API, that bookkeeping isn't needed for identical definitions. With the `inline-tools-2026-09-15` beta header, on a supported model such as `claude-opus-5-6`, a tool is defined mid-conversation by a `tool_addition` block holding a `tool_definition` in a `role: "system"` message. Sending an identical definition a second time changes nothing, so the client can safely resend it on a retry.

The guarantee depends on the definition being the same. A different definition under the same name replaces the earlier one from that position onward.